A choir's rehearsal planner keeps a readable history of everything said to and by its agent. The developer wrote a separate text extractor for each kind of entry and wonders how many are really needed.

In Claude Managed Agents (beta header `managed-agents-2026-04-01`), three events carry their text the same way. `user.message` (the client's instruction), `user.custom_tool_result` (output of a tool that the client ran) and `agent.message` (the agent's reply) each have a `content` array of blocks with this shape:

```json
{"type": "text", "text": "Move the altos' sectional to Thursday"}
```

One extractor that walks `content` and reads each block's `text` serves all three. The `user.tool_confirmation` event, which answers a paused tool call, is built differently. It carries `tool_use_id` and `result` instead:

```json
{"type": "user.tool_confirmation", "tool_use_id": "sevt_abc123", "result": "allow"}
```

The history view needs its own line format for that event, showing `allow` or `deny`.